Kwame is about to draft requirements for a redesigned checkout page. Earlier specs and research write-ups sit in one tool, the mockups sit in another, and he wants Claude to be able to use both.

Two of the MCP connections included in Anthropic's product-management plugin fit his case. MCP connections link Claude to outside tools. Notion serves as the plugin's knowledge base, and the README lists it for existing specs, research, and meeting notes. Figma fills the design category, for design context and handoff.

The split tells Kwame where each kind of material comes from: written history such as last quarter's spec or notes from a review meeting comes through Notion, while the design side comes through Figma. With both connected he can run `/write-spec`, the plugin's command for writing a feature spec or PRD (product requirements document) from a problem statement.